**`oidc.userinfo_fallback` in the Claude apps gateway**

`oidc.userinfo_fallback`, set to `true` in `gateway.yaml`, makes the Claude apps gateway fill in a developer's groups from the identity provider's userinfo endpoint. Two conditions apply: that endpoint must return the groups claim, and `oidc.google_groups` must not be set. The setting helps where the provider omits groups from a token refresh, which would otherwise leave the developer with no groups.